The Redacta plugin on the Claude marketplace provides three tools. Redacta pseudonymises patient identifiers and personally identifiable information (PII) in text by replacing them with labelled tokens, and it can restore them through a token map. Its listing gives the tool names as follows:

```
redact
reinstate
self_check
```